Opening, reopening, or marking an eligible pull request ready for review can bring in Claude's PR Steward with no request from anyone, and so can the next push to an open pull request that it hasn't yet started on. For a listed bot's pull request, the triggers narrow to a failed check or a person asking. You get this behavior by choosing **On** in a repository's **Steward** menu on the **Claude Ship** page. To extend the same triggers to drafts, choose **On (including drafts)**.